Six labels sort the competitors of a drug under analysis. Two of them concern standard of care (SOC): `target_specific_soc` and `baseline_soc`. The other four are `same_target`, `adjacent_mechanism`, `other_pipeline` and `withdrawn_failed`. Each competitor receives one of these as its category when Claude carries out Phase 1, Enumeration, of the asset-comps skill, which Anthropic publishes in the anthropics/life-sciences repository on GitHub.